**Q: I assumed that filtering on Bash in my Claude Code mod covers all shell commands. Is `{ tool: 'Bash' }` enough to block one?**

It isn't. Claude can run shell commands with either the Bash tool or the Monitor tool, so a hook limited to Bash never sees a command sent through Monitor. List both in the matcher, the filter object passed as the second argument to `on`:

```javascript
on('tool.call', { tool: ['Bash', 'Monitor'] }, hook)
```

An array in a matcher field matches any value in it. There is a third tool to consider as well. If anyone runs your mod on Windows, or with the PowerShell tool turned on, add `'PowerShell'` to the list:

```javascript
on('tool.call', { tool: ['Bash', 'Monitor', 'PowerShell'] }, hook)
```

In both lines, `hook` is your handler function.